**Q: Our analysts are wary of anything that could give two teams two different numbers. My understanding is that workflows built in Claude with the Omni Analytics plugin all pull from one shared set of data. Have I got that right?**

Yes, that matches what the Omni Analytics plugin's marketplace listing claims. In its words, "Every workflow you build in Claude draws on the same governed data, so analytics stays consistent across your organization." The claim covers every workflow, and the listing names several kinds of work: asking business questions through Omni's semantic model, exploring existing team content, building dashboards and custom apps, and setting up schedules and routines. The stated result of sharing that governed data is consistent analytics across the organization.